**Avoiding a pile of repeated instructions**

Repeating the same operator instruction on every turn leaves an application with messages it can't safely tidy up. With preserved thinking, available on Claude Opus 5.6 among other models, deleting or rephrasing a system message already sent makes later thinking invalid. Two habits prevent the problem in the Claude API: add an instruction only on an actual change and keep it for the rest of the conversation, and handle one-turn reminders with a system message that clears itself.